**`exceeds_200k_tokens`**

`exceeds_200k_tokens` is a top-level field in the JSON that a Claude Code status line script gets on stdin. It says whether the total token count from the most recent API response, with input, cache and output tokens combined, exceeds 200k. The threshold is fixed at 200k regardless of the actual context window size, so the field does not indicate how full the window is.

```json
{
  "exceeds_200k_tokens": false
}
```